Sofia keeps a long prompt in a notes file and pastes it into Claude Code for each new branch, asking for a many-agent review. Last week's run was organized exactly as she likes, and she wants that same structure every time.

That run was a dynamic workflow, a script Claude wrote to orchestrate subagents (paid plans, API access and supported cloud platforms; enabled through `/config` on Pro). Its script can be saved as a command, so the same orchestration repeats on each branch. In the session with a run she wants to keep, the steps are:

1. Run `/workflows` and select the run.
2. Press `s` to open the save dialog.
3. Press Tab to toggle between the project's `.claude/workflows/` and her personal `~/.claude/workflows/`.
4. Press Enter.

In future sessions the review runs as `/<name>` from either location.